De novo miniproteins are typically hyperstable, with Tm > 70–90 °C, so computed stability proxies should not be used to rank them. Monomer pLDDT, RMSD between design and refold, log-likelihood from an inverse-folding or language model, helix capping and buried polar groups serve as a sanity check only. A neighbouring measure, designability, combines sequence recovery of the designed backbone by an inverse-folding model with a count of alternative sequences that refold to it. In the developability profile of Anthropic's binder-gauntlet skill, the proxies are item B6 and designability is item B7.